**Our internal API sits behind a firewall with an MCP server in front of it. Do we have to self-host the sandbox for the agent to use it?**

No. In Claude Managed Agents (beta), a session running in Anthropic's cloud sandboxes can reach a private MCP server through an MCP tunnel, the feature that controls how Anthropic connects to MCP servers in your network. A server fronting an internal API behind your firewall fits this case, and so does one in front of a database.

If you later move tool execution to a self-hosted sandbox, tunnels remain available. A self-hosted session can work with tunneled MCP servers or with public ones.